Batch records at a craft brewery live in a desktop program, and an agent built on Claude Opus 4.8 will soon update tank readings there by looking at captures of the screen. The configuration file has one blank left: the size of those captures. One developer wants the largest image allowed, while another wants the smallest that still looks legible.

A middle value has evidence behind it. For computer use on Claude Opus 4.8, Anthropic's internal testing showed that images sent at 1080p give a good balance of performance and cost. That makes 1080p a sound value for the blank, well under the 2576px / 3.75MP maximum.

The setting need not be final. The brewery's own tests on its batch-record screens are the way to find the ideal settings for this program.